Direct fixes are the right response to eval audit findings that need only a small change. In an eval that compares Claude models, prompts or configurations, five examples qualify: add a `status` field, pin a seed, normalise before comparing, randomise A/B, and re-draw the train/test split. For changes of this size, the auditor makes the fix instead of only flagging the issue in the report.